**My teammate gets pop-ups from her Claude Code project in the Claude desktop app. I had my project open all morning and saw nothing. Is something broken?**

Probably not. The desktop app shows no project notification while you're viewing that project. When you aren't viewing it, three events trigger a notification by default: Claude posts in the project conversation, a thread (the session running one of your tasks) hits an error, or a thread needs your input.

If you work in a browser instead, check the side panel button at the top right of the project. It shows a dot when a thread is waiting on you and the Overview pane is closed. Projects are a public beta on Pro, Max, Ultra, Team, and Enterprise plans.